A Claude Code plugin maintainer who is willing to keep two values aligned by hand, the `version` in `plugin.json` and the version in the marketplace entry, doesn't have to use `claude plugin tag` to mark a release. Plain git works for creating the tag that dependents' version constraints resolve against. For release 2.1.0 of `secrets-vault`, the command is `git tag secrets-vault--v2.1.0`.